A crossword-construction tool on Claude Opus 5.5 uses a rolling window over long sessions, and its developer has opted in to `drop_block` so that requests keep succeeding. She assumes she is now paying for thinking blocks that get sent and thrown away, and she starts building a spreadsheet to estimate that waste.

That column can be deleted. On Claude Opus 5.5, the preserved-thinking check compares each replayed `thinking` block with the conversation that produced it, and with `drop_block` the Claude API discards the blocks that fail. Dropped blocks aren't billed.

The cost to track is in output tokens. Claude Opus 5.5 can no longer read the dropped reasoning about the grid, so it re-creates that reasoning, and output can increase. Rolling truncation also recurs on every conversation long enough to trigger it, so she should measure the drops before deciding whether to keep the window.